Telling whether a Claude Code session is `interactive` or a background job, and whether a background job is `attached` or `unattended`, comes down to checking the session kind. Since release 2.1.221, the command that displays the session kind with these labels is `/status`.